# Comparison: four records left by a post-parity burndown

The post-parity burndown prompt (`prompts/06-post-parity.md`) in Anthropic's Claude Code Migration Kit has Claude work through the `BUG(port)`, `TODO(port)` and `PERF(port)` markers in a ported codebase. Along the way it calls for several written records, each with its own trigger.

| Record | Trigger | What Claude does |
|---|---|---|
| Classification | Every marker | Labels it "fix now" or "document and close", with one line of reasoning |
| Deviation | Reviewers inherit the session's default model | Logs it, since reviewers are meant to run on the `[reviewer model]` from the Model plan |
| Rulebook amendment | A marker pattern recurs | Treats the pattern as an indictment of the migration rulebook and queues an amendment for the user |
| Cost line | The step itself | Appends one timestamped line to `migration/cost-log.tsv` |

A document-and-close marker adds one more piece of writing: its resolution is placed beside the marker, and the marker is removed in one reviewed change.

The cost log has the most exact format of the four. If the file is absent, Claude creates it with a tab-separated header of six columns: `step`, `timestamp`, `wall_clock_min`, `tokens`, `subagents` and `model`. The prompt gives this example of a valid row:

```
3	2026-06-11T14:02Z	21	2035336	35	claude-sonnet-4-6
```

The step number and values vary from run to run, while the format stays fixed. Values are separated by tabs and carry no `key=` prefixes. Where a real figure is available it is used, and where it is not, the field reads `unknown`.